**Code review: resuming a Managed Agents session with custom tools (Java SDK)**

The pull request adds reconnect logic to a service that uses the beta Claude Managed Agents API and runs custom tools, meaning tools that the service executes itself. The reviewer left four comments.

**1. Event IDs.** The patch branches on every event variant to obtain an ID. The shared `id` field can be taken from the raw JSON instead, using `com.anthropic.core.JsonValue`:

```java
Optional<Map<String, JsonValue>> obj = event._json().orElseThrow().asObject();
String id = obj.orElseThrow().get("id").asStringOrThrow();
```

**2. Duplicates.** The live loop handles events that the history pass already covered. Fill a `HashSet<String> seenEventIds` from the past events, then guard the live loop with one line:

```java
if (!seenEventIds.add(id)) continue;
```

**3. Calls left open.** The history pass only collects IDs. A past call evaluated as `ask`, meaning it paused for a decision, may still lack both a confirmation and a result. It needs answering after the reconnect, and the guard from comment 2 would skip it in the live loop.

**4. Result correlation.** The patch puts the tool's name in `customToolUseId`. That field takes the `id` of the `agent.custom_tool_use` event being answered, for example `sevt_abc123`. The corrected send, with both params classes imported from `com.anthropic.models.beta.sessions.events`, reads:

```java
client.beta().sessions().events().send(session.id(), EventSendParams.builder()
    .addEvent(BetaManagedAgentsUserCustomToolResultEventParams.builder()
        .customToolUseId("sevt_abc123")
        .addTextContent("All 42 tests passed.")
        .build())
    .build());
```

To verify the change without a stream, iterate `client.beta().sessions().events().list(session.id()).autoPager()` and print `event.type()` for each event.